# How to build the lead-finder XLSX prospect list

These steps follow the output template of the lead-finder skill in Anthropic's Small Business plugin. They cover the spreadsheet that carries the full list of prospective customer companies.

**1. Lay out the 15 columns in the fixed order.** The order is Rank, Company, Why now, Contact, Contact route, Contact confidence, Fit score, Signal score, Reachability score, Total score, Size, Location, Signal source, Warm path, Notes. The template describes the first six as the ones that get used and the rest as evidence.

**2. Fill in the working columns.** "Why now" holds the signal, the trigger that makes the company timely, written as one sentence with its date. "Contact" takes a name and title, or the word "unknown". "Contact route" takes an email address, a phone number or the path to find one.

**3. Enter the scores.** Fit, Signal and Reachability each run from 0 to 10, and a Total score column follows them.

**4. Add the remaining evidence.** "Size" can be expressed as employees, locations or a revenue band. "Location" gives the city and the distance from the owner. "Signal source" records where the trigger came from, with a link where one exists. "Warm path" notes a shared customer or connection, if there is any. "Notes" takes anything that didn't fit in the other columns.

**5. Format the sheet.** The template gives Claude three instructions here: freeze the header row, sort by total score in descending order, and format the scores as numbers rather than text.